Hana has written a small command that fills the status line in Claude Code. She wants it to show a clock that keeps ticking, and she also wants a marker whenever she is working in one of her linked git worktrees instead of the main checkout.

Two additions in Claude Code 2.1.97 (April 8, 2026) cover both wishes. The `refreshInterval` status line setting re-runs the status line command every N seconds, so a time-based display gets redrawn on a schedule she chooses. The same release added `workspace.git_worktree` to the JSON input that the status line command receives, and the 2.1.98 notes of April 9, 2026 listed it again. The field is set when the current directory is inside a linked git worktree. Her command can read `workspace.git_worktree` and print the marker when the field is set.